Halfway through reviewing a mobile app release, a product lawyer learns that one feature relies on an AI model. Her launch review did not start as an AI review, and she wonders what comes next.

In Anthropic's claude-for-legal repository, the product counsel plugin detects when a launch has an AI component and hands off to two commands of the AI Governance plugin:

```
/ai-governance-legal:use-case-triage
/ai-governance-legal:aia-generation
```

The first classifies the use case against the team's registry as approved, conditional or never, and reports whether an impact assessment is needed. The second runs that AI impact assessment (AIA) in the team's house style. This route is one side of the "plugin triangle" formed by product counsel, privacy and AI governance, three plugins designed to work together. The handoff states what question to answer, and every output is a draft for attorney review.